**Q: How do I prove that OneLogin is sending Claude two different emails? Where do I click?**

Three checks in the OneLogin Admin portal confirm it, for Enterprise plans and Console organizations using SCIM provisioning:

1. **SCIM side:** open Applications → [Claude app] → Parameters, find the field mapped to the email Claude receives, and read the OneLogin value column.
2. **SAML login side:** in that app's SSO tab, choose More Actions → Edit SAML Response or look at the SAML Attribute Statements section, and note the email attribute's source field.
3. **One person's profile:** under Users → [User], compare Username with Email.

If those two fields differ, one mapping using Username and the other using Email will produce a mismatch.